How fresh are the Security posture results that Claude Platform's Compliance API returns? They are as current as the call, because the controls are evaluated when the request is made. A report built on them should claim coverage of most of the organization's security controls, since complete coverage is not promised. To date that report, read one UTC timestamp in RFC 3339 format that applies to all returned controls: the top-level field `evaluated_at`.